The "cheapest route" rule in a measured latency search on a Claude API workload picks how each individual change gets measured: by the least costly method able to detect its effect. For some changes that means timing one request, and for others it means sizing the effect from logs. Both methods show seconds only. A change measured either way still has to face the quality eval once, inside a combination (a set of changes switched on together) or in the later stage that removes each kept change once.